A backend developer building an internal admin dashboard for a retail chain wants to refresh a table row the moment a manager rejects a request for extra spending. She assumed she would need a second lookup to get the updated record. The Claude API's Deny Spend Limit Increase Request endpoint already hands it back: a successful call returns a `SpendLimitIncreaseRequest` object. Its fields are `type` (always `"spend_limit_increase_request"`), `id`, `actor`, `created_at`, `period`, `resolution`, `resolved_at`, `resolved_by`, `spend_summary` and `status`. She can map these ten fields straight into her table model and redraw the row from the deny response. Her types should allow `null` for `resolution`, `resolved_at`, `resolved_by` and `spend_summary`, because each of those four is nullable.